**Q: To rank our ten most-invoked skills, I have to set descending order explicitly, since sorts default to ascending, correct?**

Not for metrics. On `GET /v1/organizations/analytics/skills`, the Claude API's beta Get Skill Usage endpoint (Claude Enterprise plan, `read:analytics` scope), `order` is `asc` or `desc`. It defaults to `asc` for the endpoint's sort column, `skill_name`, but to `desc` when `order_by` names a metric, which yields a top-N ranking:

```
GET /v1/organizations/analytics/skills?date=2026-03-02&order_by=invocation_count&limit=10
```

`order` applies to `order_by`, or to the default sort field when `order_by` is omitted. Sending either parameter returns 400 if the request also has `group_by[]` or a filter on `product`, `rbac_group_id` or `user_id`.